One shareable link, which also opens on a phone, holds each piece of work made with Anthropic's creation tools in the Claude app. There are two ways to revise it: by hand, selecting an element and moving it, or by instruction, telling Claude what to change. Anthropic described this on September 16, 2026 for anything produced with Claude Docs, Claude Slides, or Claude Design.